The go-live checklist at an interior-design proposal writer ends with "client profile shows active, switch on traffic". A teammate asks how anyone would know that the conversations are really being saved where the company expects.

One more line belongs on the list. With Enterprise Frontier Safeguards (EFS, in beta, which Google Cloud terms Preview) on Claude Models on Google Cloud (Google managed), retained prompts and responses are stored in the platform's own Cloud Storage bucket. The first request should be a test, and real traffic starts only once the test is confirmed to have reached that bucket. Within a few minutes of sending it, this command should list a new file:

```bash
gcloud storage ls --long --recursive gs://YOUR_BUCKET_US/slab/
```

If the test request itself fails, `storage_bucket_required` points to the bucket or project enrollment, and `storage_not_approved` points to the user profile.